**Verification Portal can't find a Claude Platform org we created moments ago. Recreate it?**

Give it a few minutes first. When **Refresh** on a linked cloud account returns “No Claude Platform organization was found for this account” and you created the Claude Platform organization recently, the fix is to click **Refresh** again after a few minutes have passed.

That retry advice is tied to a recently created organization. If yours isn't new, or the message persists, contact your Anthropic account team or Anthropic support. Give them your organization's name, the cloud account's ID, and the exact message text.